**Q: Our IT team moved my Claude Desktop folders to my new laptop and half my chats and projects are gone. What should they look at?**

This answer covers Claude Desktop on third-party (3P) when an administrator copied your data folders to the new device, as opposed to an export and import. If chats, tasks, Code sessions, or projects don't show up, there are three things to check. First, your user account has to own the copied files. Second, the `ant-did` file in the application-data directory must match the old device's copy. Third, both devices need the same organization. With MDM, that means an identical `deploymentOrganizationUuid` in both managed configurations, or none in either. With the Enterprise Admin Console, the account menu at the bottom of the sidebar should name the organization that the old device showed.